The claude-api skill's eval runner scaffold, `runner-scaffold.mjs`, has four command-line flags that shape a run of a Claude app eval: `--variant`, `--model`, `--reps` and `--timeout-s`. A variant is one version of the app's harness under test, with results stored in a directory named `baseline` or `v<N>`. The script runs under either `node` or `bun`, and the one to use is whichever is on PATH.